**`IngestRoleArn` to `ReviewRoleArn`, plus four more outputs**

`IngestRoleArn`, `ReadRoleArn`, `MaintenanceRoleArn`, `MediaErasureRoleArn`, `VerifyRoleArn`, `TranscriptsRoleArn` and `ReviewRoleArn` are Terraform outputs of the Amazon S3 setup file for Enterprise Frontier Safeguards (EFS), each returning one IAM role's ARN:

```hcl
output "VerifyRoleArn" {
  description = "The verifier role."
  value       = aws_iam_role.anthropic["verify"].arn
}
```

Four others bring the total to eleven: `BucketName`, `BucketRegion` (region of the bucket and key), `KeyArn` (the KMS key that encrypts the bucket) and `TemplateVersion` (the file's version). The published copy is for review only; customers run the **Connect storage** dialog box's file.